What the grader returns in a Claude Managed Agents outcome (beta) is an explanation. The grader is the automatically provisioned evaluator that checks the agent's artifact against the rubric, a markdown list of scoring criteria. Its explanation comes in one of two forms. One form summarizes which rubric criteria passed and which failed. The other confirms that the artifact satisfies the rubric. The agent is handed this feedback for its next iteration.